**What are all the possible outcomes once Anthropic finishes reviewing an Enterprise Frontier Safeguards application?**

For Enterprise Frontier Safeguards (EFS, in beta), the application's page in Anthropic's Verification Portal shows one of four results:

- **Approved**, with **Finish setup**: continue to setup.
- **You're approved**, with **Set up organizations**: your company can't take up the EFS terms. To pursue EFS, click **Contact support**.
- **Setup isn't open for this organization yet**: approval came through, but this particular organization can't accept the terms. Click **Contact support**.
- **Not eligible yet**: either Anthropic turned the application down, or an earlier approval ended.

These results belong to portal applications from Claude Platform, Claude Platform on AWS and Claude Models on Google Cloud (Anthropic managed).